**Worked Example: From Finding a Group to an Unconfirmed Owner-Access Check**

An administrator wants to add a colleague to an RBAC Group, a group of Users in a Claude Enterprise tenant, using the Claude platform's organization API.

She begins by listing the tenant's RBAC Groups, then retrieves the one she wants by its ID:

```
GET /v1/organizations/rbac_groups
GET /v1/organizations/rbac_groups/{rbac_group_id}
```

Next she checks whether the colleague already belongs to it. Appending `/members` to the group's path lists the group's members:

```
GET /v1/organizations/rbac_groups/{rbac_group_id}/members
```

The colleague is absent, so she calls the endpoint that adds a User. It cannot modify the membership of a group provisioned by an identity provider (source type `"scim"`), but in this example her group is not one of those.

```
POST /v1/organizations/rbac_groups/{rbac_group_id}/members
```

Suppose the reply has HTTP status 400 and this error code:

```
error_code: "rbac_group_owner_access_unconfirmed"
```

The code, whose details object is `RBACGroupOwnerAccessUnconfirmedErrorDetails`, tells her that the API could not finish checking whether an RBAC Group in her request grants owner access. Because the check was incomplete, the API made no change, and the colleague has not been added. Sending the same request a second time will not help. She makes the change in the organization's admin settings in Claude, which is where this error directs callers.